Logged in over SSH to the server that runs her agent's scripts, the developer of a plant-nursery stock app wants to fire off a quick test task. She is about to paste her main Claude credential into that shell.

She should send the task from her laptop. A Claude Managed Agents self-hosted sandbox (beta) on the Claude API splits the work between two machines. The worker host runs the environment worker, the process that executes tool calls, and holds only these values:

```bash
export ANTHROPIC_ENVIRONMENT_KEY="sk-ant-oat01-..."
export ANTHROPIC_ENVIRONMENT_ID="env_..."
```

Her own machine holds `ANTHROPIC_API_KEY` and uses the `ant` CLI or an SDK to create sessions and read queue stats. The reason for the split is that the agent's tool calls run on the worker host, so they could read a Claude API key placed there.